Ghost jobs haunt Dmitri's newsroom tool. He adds a row when a `task_started` event arrives and removes it on the matching `task_notification`, and whenever his app misses one event, a finished fact-check stays listed as running.

The TypeScript Agent SDK offers a sturdier basis: the `background_tasks_changed` message (`SDKBackgroundTasksChangedMessage`, Claude Code v2.1.203 or later), emitted when the set of live background tasks changes. Its `tasks` array is the complete live set, not a difference from the previous one. Dmitri should drop the pairing logic and replace his cached set with each payload. A missed event is then corrected at the next membership change.

```typescript
import { query } from "@anthropic-ai/claude-agent-sdk";

let live = new Map<string, string>();

for await (const message of query({ prompt: "Fact-check the draft" })) {
  if (message.type === "system" && message.subtype === "background_tasks_changed") {
    live = new Map(message.tasks.map((t) => [t.task_id, t.description] as const));
  }
}
```